Halfway through revising a script with an AI assistant, a screenwriter decides that this draft is worth putting on record. Opening another app would break his concentration, and he is not sure how much credit his account has left.

The spArxx.io connector in the Claude marketplace is meant to handle this inside the chat. It is built on MCP, which spArxx.io describes as the same open standard Claude uses for secure, authenticated tool access. Through it, an AI can do four kinds of job mid-conversation, with no app-switching: register timestamps, check the user's balance, retrieve receipts and verify blockchain anchors. An anchor is a timestamp's tie to the Polygon blockchain.

The screenwriter can ask for his balance, have the timestamp registered, and request the receipt in the conversation he already has open. The account behind the connection must first be provisioned by a human.